The `compaction` content block is what Claude returns when a request asks for a summary through compaction on demand on Amazon Bedrock (`bedrock-runtime`); the response holds exactly one such block. Compaction on demand is in beta, runs on supported models only, and must be called with the InvokeModel API, not the Converse API. Its beta is `compact-2026-09-04`, and each later request that includes the `compaction` block has to send that beta too.